**Unlinked** on the Claude Console's User profiles page marks a profile whose connection, the record tying a customer's Claude organization to the profile, has ended. It differs from **Not linked**, which marks a profile that was never linked, and from **Linked**, which marks one with an active connection. These statuses belong to Claude Platform OAuth linked billing (beta). They are visible only to members of your organization who hold the Admin role, and the same limit applies to the **Unlink** action.